**I've been using prompt hooks in Claude Code for a while and the `ok`/`reason` response feels too coarse. What should I switch to when I need more precise behavior?**

Move to a command hook, a user-defined shell command that receives the event's JSON on stdin and can return a decision. A prompt hook's evaluating model answers with `ok`, `reason`, and an optional `impossible`, and Claude Code applies a set behavior for each event. For finer control on any event, a command hook can use that event's own decision control fields. Examples include `permissionDecision: "deny"` on `PreToolUse`, `hookSpecificOutput.decision.behavior: "deny"` on `PermissionRequest`, and `hookSpecificOutput.retry` on `PermissionDenied`. That last field is one that prompt and agent hooks can't set at all.